**Q: My MCP proposal won't be finished in time for the upcoming spec release. Will the release wait for it, or is the proposal dead?**

Neither happens. Under SEP-3398, the Model Context Protocol release-cycle proposal accepted 2026-10-14, an unfinished SEP (an MCP proposal) moves to a later cycle and the release date stays where it is. Holding a release for incomplete work would make the following release harder to plan, so the process defers scope and keeps the date. A missed deadline is not treated as a rejection. Deferral gives your unfinished work another opportunity in a later release.